**Q: I'm forever promising things in chat and then forgetting to write them down. Can the productivity plugin from anthropics/knowledge-work-plugins catch those?**

Its `update` skill has a step for that, in comprehensive mode:

```bash
/productivity:update --comprehensive
```

The skill tells Claude to compare your activity against `TASKS.md`, the plugin's task list, and surface action items that aren't tracked. Its sample output shows a chat message, "I'll send the updated mockups by Friday", and an email, "I'll review the API spec this week", each followed by an offer to add it. The sample also flags a recurring meeting, "Phoenix Standup", when no Phoenix tasks are active. You pick which items to add.